Web search in Claude Tag doesn't include opening a page. A search returns content from the pages it matches, and Claude reads and cites that content. Fetching a URL from the Slack channel's sandbox is a separate action: it is a network request, so the host has to be allowed. As a result, Claude can answer from a page that search surfaced and still report that it can't open the same link.